**Who can see metrics and edit a Claude directory listing**

If a person meets the plan and role requirements for submitting a connector to the Claude directory, that person can also read reviewer feedback, look at server metrics, view the organization's submissions, and edit and submit listings. These actions all rest on the access used for submission, and they take place in the submissions dashboard of the developer portal, at claude.ai/directory/manage.